Not every non-success code in the proxy log of a Claude Enterprise MCP tunnel needs troubleshooting. Check when the entry was written: requests that arrive before the testing member has signed in to the connector with **Connect** in claude.ai can carry one particular code without anything being wrong. On a `request completed` line from `mcp-proxy`, that expected pre-sign-in `status` is `401`. Judge the tunnel by the line for the tool call made after sign-in.